**Our Messages API app runs on Claude Sonnet 5.6 and we'd like to try Claude Opus 5.6. What stays and what needs attention?**

Your thinking and tool choice settings carry over from Claude Sonnet 5.6, and the default effort matches: both models use `medium`.

Two items need work. Check the data retention requirement of Claude Opus 5.6, since a request that doesn't meet it can return a 400 error. Then search your code for any Sonnet model that is named as an advisor or as a fallback, and replace it. With the advisor tool (beta), the API rejects Sonnet models as advisors for Claude Opus 5.6. Also expect higher input and output prices than Claude Sonnet 5.6 has.